**How to turn on cloud scheduled tasks and network access under Claude's unified HIPAA configuration**

The unified HIPAA configuration is an organization setting on Claude Enterprise plans that lets a Business Associate Agreement (BAA) with Anthropic cover local and several cloud features together. Applying it turns no cloud feature on. An Owner does that afterward, at least one hour after it is applied.

1. **Decide who stays local.** Unified Claude combines chat and Cowork in one experience. Once it is on for a member, that member's new tasks run in the cloud, and starting a new Cowork (local mode) task is no longer possible. Assign a custom role without unified Claude to anyone who should keep working in Cowork (local mode).
2. **Turn on unified Claude.** In Organization settings > Capabilities, confirm that chat and code execution are on, then turn on Chat and Cowork unified. This must come before scheduled tasks, or cloud tasks created in chat or Cowork fail.
3. **Review existing Claude Code routines.** They start running again by themselves as soon as scheduled tasks are on, so the review has to happen beforehand.
4. **Turn on scheduled tasks.** The setting is at Organization settings > Capabilities > Remote sessions. Some organizations see it labeled Routines instead of Scheduled tasks.
5. **Treat network access and GitHub separately.** Read your own network policy before enabling either one. Each can open an outbound path from cloud sessions, and data that leaves through them is not covered by your BAA.

If your organization uses custom roles, also check that each role includes the features its members need.